The backend of a wedding-seating planner, written in TypeScript, asks Claude to suggest table arrangements. Its developer needs one handler for Claude failures, a separate note for server faults, and a way to spot a payment problem.

In the Claude TypeScript SDK the error classes are properties of `Anthropic`. `APIError` is the broad one: it matches error responses, error events in a stream, client timeouts and connection failures before a response. It does not match a stream whose connection drops. `InternalServerError` matches every 5xx, such as 500, 504 and 529. Status 402 has no class of its own, so check `status` on an `APIError`.

```typescript
try {
  await suggestTables(); // the app's function that calls Claude
} catch (err) {
  if (err instanceof Anthropic.InternalServerError) console.log("server fault");
  else if (err instanceof Anthropic.APIError)
    console.log(err.status === 402 ? "check billing" : "Claude call failed");
  else throw err;
}
```